Resuming from `stop_reason: "pause_turn"` takes two steps in the Claude API. This stop reason appears when the sampling loop for server-side tools (code execution, web search and others) hits its iteration limit. First add the paused response to `messages` as a new assistant message, with its content unchanged. Then send another request, and the server picks up where it left off. In Python:

```python
messages.append({"role": "assistant", "content": response.content})
response = client.messages.create(
    model="claude-opus-5-6", max_tokens=16000, messages=messages, tools=tools
)
```

Once a response has a `container`, also pass the last `container.id` as `container`.